**Detecting an edited plan or a plan sent to the team lead**

A Python Agent SDK application can learn how a plan's approval went by inspecting the `ExitPlanMode` tool's output. If the user revised the plan before giving approval, the output includes `planWasEdited` set to True. If a teammate forwarded the plan to the team lead to approve, the output includes `awaitingLeaderApproval` set to True. The ID of that request to the lead, when supplied, is in the optional string `requestId`.

```python
{
    "awaitingLeaderApproval": bool | None,  # True when sent to the team lead
    "requestId": str | None,  # ID of that approval request
    "planWasEdited": bool | None,  # True when the user edited the plan
}
```